**Q: I can't find Claude Slides or Claude Docs anywhere in our HIPAA-ready Enterprise workspace. Did I miss a setting? A colleague is looking for Claude Design too.**

The explanation is your organization type. Claude Design, Claude Slides and Claude Docs are all beta features, and none of the three is available yet for HIPAA-ready Claude Enterprise organizations, meaning organizations whose Primary Owner activated HIPAA compliance under "Data and privacy" and accepted Anthropic's Business Associate Agreement (BAA).

This differs from a feature like Skills, which is off by default in a HIPAA-enabled organization but can be turned on by an Owner without BAA coverage. The three beta products are listed as not available yet, and the BAA excludes them as features currently in beta.